**A four-turn Agent SDK session: "Fix the failing tests in auth.ts"**

An example Claude Agent SDK session for the prompt "Fix the failing tests in auth.ts" takes four turns, each turn being one pass through the agent loop:

1. Claude calls `Bash` to run `npm test`.
2. Claude calls `Read` on `auth.ts` and `auth.test.ts`.
3. Claude calls `Edit` to fix `auth.ts`, then `Bash` to re-run the tests.
4. Claude gives a text-only response.

Turns 2 and 3 show that one turn can contain several tool calls. The SDK yields an `AssistantMessage` for each call.